The La Growth Machine extension for Claude includes five tools for audiences and leads. The audience tools are `get_audience`, `get_audience_leads` and `create_audience_from_linkedin_url`. The lead tools are `get_lead_logs` and `get_lead_conversations`. La Growth Machine (LGM) is a multichannel sales outreach platform, and its Claude marketplace listing names exploring leads among the things that the extension lets Claude do.